**Leaving the `budget_reached` state**

`budget_reached` means the tracked list cost of a Claude Managed Agents (beta) session has reached the session's budget, an amount given in cents ("500" is $5). The paused work resumes automatically in two ways: the budget is removed, or it is changed to a value higher than the list cost already consumed. On resuming, the session emits one `workflow_run.status_running` event per workflow run that the budget had paused. Runs that an interrupt paused are not restarted by the change.